**When an agent misfires or skips an available tool**

If an agent built on the Claude API misfires, or never picks up a function you exposed to it as a tool, the top cause is vague wording about what the tool does. Claude's decision to call or not call rests on that text. The fix is to be specific in the tool definition's `description` field. Two weather tools, for example, are told apart by these lines:

```typescript
description: "Get today's current weather for a city."
description: "Get the weather forecast for the next few days for a city."
```